Anselm contributes to one of the official MCP SDKs. He reads a proposal that would alter how connections are handled and worries that it will be adopted before anyone checks whether the libraries can implement it, or in what order they should ship it.

The MCP Transports Working Group's charter addresses this through its relationship with the SDK WG. Official SDKs implement transport changes, so the two groups coordinate on three things: feasibility, reference implementations and rollout sequencing. Anselm's doubt about whether the change is buildable is a feasibility matter, and his question about shipping order is rollout sequencing.

The Transports group also counts it as a success criterion that transport changes affecting official SDKs are coordinated with the SDK WG and have clear implementation guidance. SDK APIs unrelated to transports stay outside the Transports group's scope.